**Q: Do auth attack patterns like confused-deputy go to MCP's Security group or its Authorization group?**

Both have a stake. The Authorization Interest Group of the Model Context Protocol (MCP) contributes threat modelling input by cataloguing authorization-related attack surfaces: token confusion, confused-deputy, audience mismatch, and redirect handling. That catalogue informs MCP's Security Best Practices documentation, so confused-deputy patterns are in scope there. The Security IG (Interest Group) is a related group, and three risks sit at the boundary between the two: token-audience confusion, issuer validation, and account-linking risks.